A spreadsheet-cleanup service tells its agent what a finished result should look like. It currently opens a session, then sends that definition in a second request. If the worker dies between the two steps, a session is left waiting with no job.

Claude Managed Agents removes the gap. An outcome-driven session can begin with one create call by placing a single `user.define_outcome` event in `initial_events`, the array of events submitted at session creation. The separate send is no longer needed, and since the array is non-empty, the session is created directly in `running`.

Two rules govern the event. It must include a `rubric`, or the request returns 400. Only one is allowed per array, and a second `user.define_outcome` also returns 400. The service confirms that work began by checking `status` on the create response.